Claude Sonnet and Claude Haiku models span all four tiers of the minimum cacheable prefix, the token length below which prompt caching stores nothing:

- 512 tokens: Claude Sonnet 5.6, Claude Sonnet 5.5 and Claude Haiku 5.5
- 1024 tokens: Claude Sonnet 5, Sonnet 4.6, Sonnet 4.5 and Sonnet 4
- 2048 tokens: Haiku 3.5
- 4096 tokens: Haiku 4.5

The values in the 512-token tier should be checked against the prompt caching docs before an application relies on them.